**`claude_code_self_hosted_orchestrator_spawn_hooks_total{result="ok"}`**

This Prometheus series is the throughput measure for Claude Code self-hosted environments (public beta on Team and Enterprise plans) that run the on-demand orchestrator, the optional process that starts runners as sessions queue.

```text
claude_code_self_hosted_orchestrator_spawn_hooks_total{result="ok"}
```

The counter increments once per successful `spawn-runner` hook. Since it lives on the long-lived orchestrator, it stays meaningful under `rate()`. It counts hook invocations rather than sessions, so pre-warming and repeated spawns for the same session make it diverge from session counts.